List, fetch, write: a Ruby program collects a file from a Claude Managed Agents session in those three moves. The listing is limited to one session by passing its ID as `scope_id`, and it carries the beta name `managed-agents-2026-04-01`. An ID taken from the listed entries selects the file to fetch, and the fetched content is saved locally. The calls, in order, are `client.beta.files.list`, `client.beta.files.download` and `File.binwrite`.

```ruby
session_files = client.beta.files.list(
  scope_id: session.id,
  betas: ["managed-agents-2026-04-01"]
)
first = client.beta.files.download(session_files.data[0].id)
File.binwrite("result.txt", first.read)
```